A tooling developer named Sam wrote a hook script that logs which Claude Code instance triggered it. With several sessions open, searching the process list by name returns multiple matches, and Sam cannot tell which one is the parent.

Claude Code v2.1.214 or later supplies the answer in `CLAUDE_PID`. Claude Code sets this variable to its own process ID in the subprocesses it spawns: Bash tool commands, PowerShell tool commands, and hook commands. A script reads it to identify, or deliberately signal, the parent process:

```bash
echo "triggered by Claude Code process $CLAUDE_PID" >> /tmp/hook.log
```

The variable has a protective use too. On Linux, the Bash tool's shell integration uses `CLAUDE_PID` to refuse a `pkill` pattern that would match the Claude Code process itself, so a broad cleanup command run through that tool can be rejected.